An application that binds a pre-started Claude Code process to a session needs to know when that binding fails and whether the user's prompt ran. In the TypeScript Agent SDK, any claim error whose message does not begin with "option_not_applied" means the prompt never ran, so the fallback is to launch that session through `query()`. The error arrives through `spare.claimed.catch(...)` on the spare created by `prewarm()`, an alpha function available from SDK v0.3.282.

```typescript
spare.claimed.catch((error: Error) => {
  if (!error.message.startsWith("option_not_applied")) {
    // The prompt didn't run: start this session with query()
  }
});
```